**Reuse our existing employee org, or start fresh?**

*We've had a Claude organization for staff for a while. Does EFS force us to make another, and is one choice easier to back out of?*

Both routes are open: you can link the existing organization or create a new internal organization for staff use. Enterprise Frontier Safeguards (EFS, in beta) starts the same way for each. In the Verification Portal, select the organization that carries your customers' traffic, then follow the setup steps on the **Enterprise Frontier Safeguards** card under **Programs**.

Neither choice is easier to reverse, because the link between the two organizations can't be undone in either case. After linking, changes in the portal are limited to a person who is an admin of all the linked organizations.